A retailer's infrastructure team demands a device certificate on every internal host. The MCP server they deployed through `managedMcpServers` gets one, but two endpoints never do: a server that came with a team's plugin, and the sign-in service on a separate host.

Claude Desktop on 3P presents no TLS client certificate to an MCP server that only a plugin declares. It also presents none to an authorization server on another host. Certificates from the operating system's store are presented to remote servers in `managedMcpServers` that require mutual TLS.

For either of the two endpoints, the fix is to put a gateway or reverse proxy in front of it, one that asks for no client certificate. The connection to the plugin's server still needs authentication, and the team should provide it with headers or OAuth.